For a restriction or a ban to land on one customer of a platform instead of the organization that runs it, Anthropic has to be able to tell whose Claude API traffic is whose. It needs to separate that customer's requests from what the organization sends for itself and from what it sends for every other customer. User profiles provide this separation for end customers, the people or companies using Claude through the platform.